**Leaving room for the answer after extended thinking**

A Claude Code response needs output space for the answer itself, beyond what is budgeted for extended thinking. When the configured thinking budget exceeds the maximum response length, that space is gone and the request fails. Setting `CLAUDE_CODE_MAX_OUTPUT_TOKENS` higher than the thinking budget restores it. The failure shows up as `API Error: 400 ... max_tokens must be greater than thinking.budget_tokens`.